**The two components of Pagespool's Website SEO Audit plugin, compared**

Under the heading "What's included", the Claude marketplace listing for Website SEO Audit names two items. Both belong to the same plugin, which Pagespool makes, but the listing describes them in different terms.

| Item | What the listing says about it |
|---|---|
| Pagespool for SiteOne Crawler | Connects to `api.pagespool.com` |
| `website-seo-audit` | An SEO audit of a website, with new titles and meta descriptions to paste in |

The first item, Pagespool for SiteOne Crawler, is described by the address that it reaches. Its entry states that it connects to `api.pagespool.com`.

The second item, `website-seo-audit`, is described by what it produces and by when it applies. Its product is an audit of a site's SEO (search engine optimization), delivered together with new titles and meta descriptions. A meta description is the short summary text attached to a web page. The item's description says to use it when somebody asks what is wrong with their site's SEO, why the site doesn't show up or rank on Google, or how to improve it.

That second description matches the plugin's headline claim. According to the listing, Claude checks a site page by page, tells the user the one thing to fix first, and writes fresh titles and descriptions for pasting in, so that the user can learn what keeps the website from showing up well on Google.